A Binder Gauntlet run, using Anthropic's Claude Code skill for miniprotein binder design, proceeds in a fixed order once `TOOLS.md` (the file describing how to call each tool) is filled in. The user starts Claude Code in the working folder `~/binder-run`, pastes the setup check provided in the guide, and fixes anything it reports. Next comes the design brief, also pasted from the guide. A first run takes about an hour on one GPU. Afterwards the user reviews three files: `report.md`, `designs.csv` and `dossier.md`.